**Who decides whether retail AI tools succeed**

Store associates, customer service representatives, category managers and digital marketers are the frontline staff who ultimately determine whether AI tools succeed or fail in a retail company. Their support is needed along with that of executives (CEO, CFO, COO), merchandising and product leaders, marketing leaders, store operations leaders, technology leaders (CIO, CTO, Chief Digital Officer), supply chain and logistics leaders, customer service leaders, and department heads in key pilot areas. Anthropic sets out this coalition in its Enterprise AI Transformation Guide for Retail as the meaning of stakeholder alignment.